**Q: What `type` values can a PagerDuty log entry have? Also, can I tell whether someone got a text or a call?**

The pagerduty-api reference in Anthropic's claude-tag-plugins repository lists eleven values: `trigger_log_entry`, `acknowledge_log_entry`, `unacknowledge_log_entry`, `assign_log_entry`, `escalate_log_entry`, `notify_log_entry`, `resolve_log_entry`, `snooze_log_entry`, `annotate_log_entry`, `responder_request_log_entry` and `status_update_log_entry`.

To learn how a person was notified, look at entries of type `notify_log_entry`. They have a `.channel.type` field whose value is `sms`, `phone`, `email` or `push_notification`, so a text shows as `sms` and a call as `phone`. You can read the entries for one incident with `GET /incidents/{id}/log_entries`, or account-wide with `GET /log_entries`.